An agent might not hit its first slow tool call until turn twenty, which makes it tempting to extend the tool list only at that point. On the Claude Messages API, that late edit has a cost: the prompt cache is invalidated because `tools` changed, and earlier thinking blocks can be affected. For async tools, where slow custom tool results are delivered later on Claude Opus 4.8 and newer models, avoid this by declaring the wait tool (`"type": "wait_20261101"`, `"name": "wait"`) on request one. Leave it in place on every subsequent request that includes `tools`.